Hikers message a trail-conditions bot, and its Go back end must tell three situations apart: too many requests, some other error from the Claude API, and no usable answer at all. The Go SDK has no class per status. Its one error type, `*anthropic.Error`, is filled by `errors.As` for every error response, and a single status is tested by comparing `StatusCode`:

```go
var apierr *anthropic.Error
if errors.As(err, &apierr) {
    if apierr.StatusCode == http.StatusTooManyRequests {
        // 429
    } else {
        // another error response
    }
} else if err != nil {
    // no *anthropic.Error
}
```

The last branch receives any other non-`nil` `err`, which means a connection failure, a client timeout (the SDK stopped waiting), or a connection that dropped in mid-stream.